Task folders with no session record are the folders of new tasks that stopped before Claude Desktop on third-party (3P) saved them. Automatic deletion removes such a folder only if both `chatSessionRetentionDays` and `taskSessionRetentionDays` are set. The app waits until nothing in the folder has changed for the longer of the two periods. With 30 days for chats and 90 for tasks, for example, that wait is 90 days.